**The same model name, a different answer per platform**

Claude Opus 5.6 can drive a browser through the Claude API, yet it is absent from the corresponding list for Amazon Bedrock (a listing separate from Amazon Bedrock (bedrock-runtime)). Gaps like this one are the reason a deployment plan has to confirm the platform and model as a pair. The feature in question is the browser use tool, `browser_toolset_20260801`, which is restricted to select models. Requests that use it go through the Messages API, and an agent built on Claude Managed Agents cannot use it.